A finance team stores a row for every review of its agent-built valuation models, including the verdict and token counts. The developer needs the exact shape to design the table.

In Claude Managed Agents (beta), an outcome has a separate grader score work against a rubric, and each finished grading pass produces a `span.outcome_evaluation_end` event on the session event stream:

```json
{
  "type": "span.outcome_evaluation_end",
  "id": "sevt_01jkl...",
  "outcome_evaluation_start_id": "sevt_01def...",
  "outcome_id": "outc_01a...",
  "result": "satisfied",
  "explanation": "All 12 criteria met: revenue projections use 5 years of historical data, ...",
  "iteration": 0,
  "usage": { "input_tokens": 2400, "output_tokens": 350, "cache_creation_input_tokens": 0, "cache_read_input_tokens": 1800 },
  "processed_at": "2026-03-25T14:03:00Z"
}
```

The `usage` object has four counts: `input_tokens`, `output_tokens`, `cache_creation_input_tokens`, and `cache_read_input_tokens`. Each deserves its own column, next to `result`, `explanation`, the 0-indexed `iteration`, and the `processed_at` timestamp. The `outcome_id` lets the team group all rounds of one valuation model.